**`aws sts get-web-identity-token` for verifying Claude API federation**

The AWS CLI command `aws sts get-web-identity-token` fetches an STS-issued identity token, which makes it the first step in verifying a Workload Identity Federation setup for the Claude API. Run it from inside the workload:

```bash
JWT=$(aws sts get-web-identity-token \
  --region us-east-1 \
  --audience "https://api.anthropic.com" \
  --signing-algorithm RS256 \
  --duration-seconds 300 \
  --query WebIdentityToken --output text)
```

The second step is to exchange `$JWT` directly at the Claude API token endpoint, `https://api.anthropic.com/v1/oauth/token`, and inspect the response.